A legal operations analyst is asked to justify the minutes her team would spend describing its negotiating positions to a tool. Her manager's question is where those answers go afterward.

In the commercial-legal plugin of Anthropic's claude-for-legal repository, the cold-start interview (the setup conversation that writes the team's practice profile) answers this when it asks for a playbook, the team's stated contract positions and fallbacks. The positions feed two commands, /review and /review-proposals.

The review skills diff contracts against these positions, so an incoming agreement is compared with what the team says it wants. The playbook-monitor surfaces proposals when practice drifts from the stated position. The plugin describes every output as a draft for attorney review, not a legal conclusion, so a lawyer on her team still verifies and decides.